**How the entity-compliance skill gathers filing requirements**

During initialisation, the entity-compliance skill in Anthropic's claude-for-legal corporate-legal plugin works through every jurisdiction where an entity is registered, domestic or foreign. It has Claude first ask for a current compliance report from the registered agent, which it calls "the most authoritative source." Without a report, Claude records what the user knows: filing type, due-date basis, last filed date and typical fee. Gaps are flagged `unknown` rather than filled from a cached reference, and the user then confirms with the registered agent or Secretary of State.